**Q:** Got a "GitHub App preflight failed transiently" message in Claude Code. Do I need to reinstall or reconfigure something?

**A:** Just retry shortly. The full message reads:

```
The GitHub App preflight failed transiently (network or service hiccup) — retry in a moment to start from GitHub instead
```

"Transiently" means that the failure is temporary, and the message attributes it to a network or service hiccup. The remedy that Claude Code gives is to wait a moment and try again so that you can start from GitHub. Problems with the account link have their own wording in Claude Code, such as `GitHub isn't connected to your Claude account, so this repository can't be cloned in the cloud`.